**Q: What's the default Fable model in Claude Code now, and what does it cost?**

Claude Code 2.1.321, released November 9, 2026, added Claude Fable 5.2 and made it the default Fable model. Its model ID is `claude-fable-5-2`, and it has a 1M context window. The release listed the price of Claude Fable 5.2 as $8/$40 per Mtok (million tokens), with cache reads at $0.20 per Mtok. That cache-read rate belongs to Claude Fable 5.2 only, since cache-read pricing differs by model. To see whether your install is 2.1.321 or later, run `claude --version`.